**Q: There must be a state file somewhere that tracks which matter is active in ip-legal. What's it called?**

No separate state file exists. In the matter-workspace skill of the ip-legal plugin (Anthropic's claude-for-legal repository), the single source of truth for the active matter is the `Active matter:` line under `## Matter workspaces` in the practice-level CLAUDE.md, the file that holds the practice profile. Running `/ip-legal:matter-workspace switch <slug>` edits that line to name the chosen matter. Running `/ip-legal:matter-workspace none` detaches from any matter by setting the line's value to:

```
none — practice-level context only
```

To see which matter is active, read that line.